"Only pods that mount our special token can reach Claude," a developer at a custom T-shirt print shop assumed. The slogan generator on the shop's k3s cluster has a projected token made for the Claude API, and the access rule checks the service account but says nothing about whom a token is meant for.

The assumption is wrong. Every Kubernetes pod already has a default-audience token projected into it. In Workload Identity Federation (WIF), the federation rule decides which tokens may be exchanged for an Anthropic access token, and a rule that omits the `audience` matcher matches those default-audience tokens too. The purpose-made projection therefore restricts nothing until the rule requires an audience. The fix is to add `"audience": "https://api.anthropic.com"` to the rule's `match` block and keep the same value on the pod's `serviceAccountToken` projection.